**Progressive disclosure in Agent Skills**

Progressive disclosure is the approach that lets an agent access many Agent Skills without loading all of their instructions up front. It works through three stages. In discovery, at the start of a chat session, the agent reads only each skill's `name` and `description`. In activation, it loads the full `SKILL.md` body of a skill whose description matches the user's request. In execution, it follows the instructions in that body.